To see the memory versions of a memory store, send GET /v1/memory_stores/{memory_store_id}/memory_versions, which yields `*pagination.PageCursor[anthropic.BetaManagedAgentsMemoryVersion]` in Go. A single version is fetched with GET /v1/memory_stores/{memory_store_id}/memory_versions/{memory_version_id}. The Anthropic Go SDK names these beta calls `List`, given the store's ID, and `Get`, given the version's ID. Together with `Redact` they make up `client.Beta.MemoryStores.MemoryVersions`.

```go
// listParams is an anthropic.BetaMemoryStoreMemoryVersionListParams
page, err := client.Beta.MemoryStores.MemoryVersions.List(ctx, memoryStoreID, listParams)

// getParams is an anthropic.BetaMemoryStoreMemoryVersionGetParams
version, err := client.Beta.MemoryStores.MemoryVersions.Get(ctx, memoryVersionID, getParams)
```